A developer at a hotel group inherits a script that checks whether employees may ask for a connector. The script never names an organization, and the new key she was handed has no organization of its own.

She must change the call. The Claude API's Get Connector Request Block endpoint retrieves the block that stops an organization's members from asking for one directory connector. Its `organization_id` query parameter is optional in general, but a key with no organization of its own must always pass it, as a UUID or an `org_`-prefixed ID:

```
GET /v1/organizations/connector_request_blocks/{directory_connector_id}?organization_id={organization_id}
```

The header `anthropic-beta: ce-connectors-2026-09-16` is required too. The endpoint sits in the beta Connectors API, which Claude Enterprise organizations can use; Claude Platform (Claude Console) organizations and organizations with HIPAA readiness enabled cannot.